**Q: I've been running Claude in Chrome with approvals skipped, but it keeps stopping whenever it wants one particular connector tool. Is that a bug?**

Check whether that connector tool is set to "Always ask." If so, the behavior is intended. "Skip all approvals" is the Claude in Chrome permission mode in which Claude doesn't pause to ask and nothing automatically checks its actions, but a connector tool marked "Always ask" is the exception. Claude is built to ask before each use of that tool, even in Skip.

One caveat applies to scheduled work: a scheduled task may finish without it. Skip itself is meant only for tasks where you completely trust every action, connector, file and app involved.